An engineer at a moving company proposes tampering with a few live customer chats to see whether its quote assistant on Claude Fable 5.2 catches altered history. The goal is right and the method is wrong: the test that proves the enforced path of the preserved-thinking check runs with a test key, never against production traffic.

The self-test is a purpose-built broken conversation of three short requests, sent with the `thinking-binding-controls-2026-08-01` beta value and billed at the model's normal rates. The first is a one-turn conversation that mints a `thinking` block. The second replays it honestly as turn two and should return `input_transformations: []`. The third replays it with the first user message edited and should return one `{"type": "thinking_dropped", ...}` entry with `reason: "prefix_binding_mismatch"`. In error mode, the expected result of that edited replay is the 400 instead.